**Retrieving Cowork and Claude Code transcripts without a beta feature**

An organization that wants transcripts of its users' Cowork or Claude Code sessions no longer depends on a beta feature to get them. Support for sessions on users' machines first appeared in beta on August 11, 2026, for Claude Enterprise organizations. On August 26, 2026, the beta label was removed for these two kinds of session. The interface that serves the transcripts is the set of session endpoints in the Compliance API.